Preservation of records outside a customer-managed encryption key (CMEK), where Anthropic keeps specific records under Anthropic-managed encryption, is subject to two controls. It requires a human reviewer's explicit decision, and it follows Anthropic's retention policy for commercial data. Both conditions apply outside of CSAM screening, which is the stated exception to them.